"Recommendation-forward" describes how Claude runs the `/claude-api build-eval` interview, in which the `claude-api` skill builds an eval for a Claude app. For each decision, Claude's own pick is listed first and labelled "(Recommended)". A user who trusts the defaults clicks through in seconds, and one who disagrees overrides at the exact point they care about. The reasoning is that a concrete proposal is much easier to react to than an open question.